Transcripts are readable copies of prompts and responses. When a company connects a bucket to offer Enterprise Frontier Safeguards (EFS) to its customers on Claude Platform, it should use one that can receive both Transcripts and Safety Cases. Lacking a bucket of that kind, the company receives no Safety Cases for any request that carries a user profile ID.